**Three rungs of a research lab: a role-by-role account from the Garvan Institute**

Agentic tools, in which AI agents carry out tasks such as writing code under a person's direction, affect each career stage differently. Scientists at the Garvan Institute of Medical Research described three stages in a customer Q&A with Anthropic.

**The PhD student.** Professor Sarah Kummerfeld, Garvan's Chief Scientific Officer, said a doctoral student ordinarily writes every line of code. With Claude, "even our PhD students are essentially becoming managers," overseeing a team of agents. The results she named were higher productivity, room to think at a high level, more time in the science itself, and hypotheses that students could not have come up with in the same way before.

**The postdoc.** For Professor Daniel MacArthur, the postdoc is the measure of an institution. Expressing excitement and support for AI is easy, he said. The big test is how quickly an organization moves a postdoc from enthusiasm about agentic coding tools to actually writing real software with them. Setting up an enterprise agreement is only part of this. The organization also has to work out how to support its teams, build the right guardrails, and get everything cleared out of their way so that they can start executing as quickly as possible.

**The lab head.** Many research leaders had told MacArthur they were too busy to try the tools. He argued that they stand to benefit more than anyone, because careful design of research questions and interpretation of complex results, in which leaders are deeply experienced, are exactly what agent-based approaches require. A few afternoons spent learning a system like Claude Code was, in his judgment, about as high-leverage an activity as he could imagine for a lab head at that moment.